Prompt chaining is a multi-LLM workflow that decomposes a task into sequential subtasks, where each step builds on the results of the steps before it. This definition comes from the Claude Cookbook notebook "Basic workflows", published by Anthropic in December 2024. The notebook illustrates the pattern with structured data extraction and formatting, in which raw text is progressively transformed into a formatted table. Like the other workflows there, chaining trades cost or latency for potentially better performance, and its Python sample is not production code.